**Q: Which bits of state do I need to persist when running custom tools for Claude Managed Agents in C#, and at what points?**

Two writes, both inside the function that executes the tool (call it `Run`), and both to storage that survives your client. Save the call's ID before the tool starts, then save the output before you send the result.

```csharp
// StoreStarted, StoreOutput and RunCustomTool are your own functions.
await StoreStarted(call.ID);
var text = RunCustomTool(call.Name, call.Input);
await StoreOutput(call.ID, text);
await client.Beta.Sessions.Events.Send(session.ID, new()
{
    Events = [new BetaManagedAgentsUserCustomToolResultEventParams
    {
        CustomToolUseID = call.ID,
        Content = [new BetaManagedAgentsTextBlock { Text = string.IsNullOrEmpty(text) ? "(no output)" : text }],
    }],
});
```

Build this before you add reconnect logic, because a call whose result failed to send looks unanswered after a reconnect.